**Porting our Compliance API job over to Claude Platform on AWS. Which key goes in the config, the Compliance Access Key or the Admin API key?**

Neither one. On Claude Platform on AWS, requests to the Compliance API (`/v1/compliance/*`) authenticate with the platform's own credentials, so the job has to use those in place of a key. Claude Models on Google Cloud (Anthropic managed) follows the same rule: the platform's credentials stand in for a key there too.

The Compliance Access Key (`sk-ant-api01-...`) and the Admin API key (`sk-ant-admin01-...`) that you're thinking of are what key-based callers use. If your job currently assumes one of them is always present, the authentication step is the part to rework for these two platforms.